Headers whose names match `anthropic-ratelimit-*` report rate limits on Claude API responses. The Anthropic C# SDK reaches them when the call goes through `client.WithRawResponse`, which returns the HTTP response. Passing a name such as `anthropic-ratelimit-requests-remaining` to `TryGetHeaderValues` fills the `out` variable `values`, and `string.Join(", ", values)` formats it for printing.

```csharp
using var response = await client.WithRawResponse.Messages.Create(new MessageCreateParams
{
    Model = "claude-opus-5-6",
    MaxTokens = 1024,
    Messages = [new UserMessageParam { Content = "Hello" }],
});

if (response.TryGetHeaderValues("anthropic-ratelimit-requests-remaining", out var values))
{
    Console.WriteLine(string.Join(", ", values));
}
```